**Q: In my Claude prompt eval I now have two numbers per test, one from a model judging the answer and one from my syntax check. How do I get a single score?**

A simple approach is to average them. Do it inside `run_test_case`, the Python function that handles one test case:

```python
model_grade = grade_by_model(test_case, output)
model_score = model_grade["score"]
syntax_score = grade_syntax(output, test_case)

score = (model_score + syntax_score) / 2
```

Here `grade_by_model` is your model grader, and its result holds the number under the `"score"` key. `grade_syntax` is your code grader, which picks the validator for the test case's format and returns 10 if the output parses or 0 if it doesn't. A model score of 8 with valid syntax gives (8 + 10) / 2, or 9.